A contractor cleaning up a retailer's Zoom Phone inventory wants to list every number, look one up, edit it, and delete numbers nobody is using. She types `phone:read:number:admin` from habit and then checks it against the granular OAuth scopes reference in the Zoom plugin, part of Anthropic's knowledge-work-plugins repository.

The reference spells the lookup scope differently. Get a phone number uses the plural `phone:read:numbers`, while Update a phone number uses the singular `phone:update:number` and Delete unassigned phone numbers uses the singular `phone:delete:number`. List phone numbers has its own scope, `phone:read:list_numbers`. Each takes an `:admin` or `:master` suffix, so her corrected admin-level list reads:

```
phone:read:list_numbers:admin
phone:read:numbers:admin
phone:update:number:admin
phone:delete:number:admin
```